An audiobook publisher records what each manuscript-preparation run consumed. The developer's code fetches totals only in its success handler, so runs that stop any other way leave blank rows in the ledger.

Claude Managed Agents (beta) delivers those totals in the `session.usage` event, which removes the need to poll the session. The session emits one immediately before it goes idle, whatever the stop reason, so a single handler covers every way a run comes to rest. It emits another when a thread pauses at a session budget, the spend cap that can be set on a session.

The event travels on the session stream and is also kept in the event history, which lets the developer fill in rows for runs that nobody was watching live. It follows idle transitions and has no timer, so the ledger should not expect one at regular intervals while the agent works.